**How long a Security posture attestation lasts**

The Security posture page in claude.ai Organization settings compares an organization's Claude settings with Anthropic's recommended security controls. A control is one recommended setting or practice. An attestation is a person's recorded statement of how the organization stands on a control: Completed, Accepted risk, or Failed.

Three kinds of event end an attestation. A person can clear it or change it. Its end date, held in `review_date`, can arrive. On an automatic control (one decided by an automatic check) or an information-only control (one that is reported and not rated), the current value of the setting can change. That third case has a variant: for an accepted risk on some automatic controls, the attestation ends when the check passes. Until one of these happens, the attestation remains in effect.

What a control shows afterward depends on its kind. An automatic control with no attestation in effect takes its result from its check. A manual control, which a person decides because Anthropic cannot read the setting, becomes Not attested.

The Compliance API Activity Feed is the record of what changed, when, and who changed it, but it covers these endings unevenly. An activity, also called an event, is written when someone attests to a control, changes an attestation, or clears one. An automatic ending is recorded only sometimes, so an attestation can lapse with no matching activity.

Anthropic keeps the latest attestation for each control, together with any comment saved with it. That storage applies even to organizations that use customer-managed encryption keys, zero data retention for Claude Code, or a HIPAA-ready Enterprise plan.